**Shelving a finished claim session on Bedrock**

Ilse runs claims automation at a regional insurer. Her team's agent works each claim in its own session on Amazon Bedrock, and when a claim closes she edits a spreadsheet column to "done" by hand, because she never found a way to put the session itself away.

The Claude API has an operation for this. Archive Session, in the beta part of the API for Managed Agents on Amazon Bedrock, archives one session. It is a `POST` to a path that ends in `/archive`:

```
POST /anthropic/v1/sessions/{session_id}/archive
```

Ilse fills in `{session_id}` with the identifier of the session for the closed claim and sends the request with the `POST` method. The path begins with `/anthropic/v1/`, and the call answers with the session object.